# Pairing session: porting an order-entry agent to Claude Haiku 5.5

Two engineers are moving a Messages API agent off Claude Haiku 4.5.

**Priya:** The agent drives a desktop app through computer use. What changes first?

**Tomás:** We stop sending the `computer-use-2025-01-24` beta header, and the `tools` entry becomes `{"type": "computer_toolset_20260801"}`. After that we apply the other request and agent-loop changes for migrating from `computer_20251124`.

**Priya:** Our sandbox can't zoom.

**Tomás:** Then we add `"configs": {"zoom": {"enabled": false}}`, because the toolset has zoom switched on by default.

**Priya:** Half the orders are typed into a supplier's website. Is there something aimed at that?

**Tomás:** Claude Haiku 5.5 supports the browser use tool, `browser_toolset_20260801`, for tasks inside webpages. We couldn't use it before, since Claude Haiku 4.5 has no support for it.

**Priya:** Our loop takes the first content block and acts on it. We never set `thinking`, so that's safe?

**Tomás:** It isn't. Adaptive thinking runs on Claude Haiku 5.5 unless we send `thinking: {"type": "disabled"}`, so the first block may be a thinking block holding the model's reasoning. The loop should pick blocks by `type`. When it returns tool results, it passes the `thinking` blocks back exactly as received.

**Priya:** One step forces our own order-lookup tool by name.

**Tomás:** On Claude Haiku 5.5, forcing a call that way, or with `tool_choice` set to `any`, means no thinking: the tool call opens the response. If that step benefits from reasoning beforehand, we switch to `tool_choice: {"type": "auto"}` and explain in the prompt when the lookup should happen.